A Skill, meaning a folder of instructions, scripts and resources that Claude loads when relevant, should replace a prompt once a user is typing that same prompt repeatedly across multiple conversations. This is Anthropic's advice in "Skills explained," dated March 5, 2026. One recurring instruction it cites is "review this code for security vulnerabilities using OWASP standards." Anthropic says the change saves re-explaining procedures each time and ensures consistent execution.